**Nightly job lists our Claude files, grabs the IDs and sends each in a Messages request. A handful fail before the model even runs. The files are clearly listed, so why?**

Check whether those files have expired. In the Files API, a file that has passed its `expires_at` timestamp can keep appearing in list responses for up to 30 days, and its metadata (`GET /v1/files/{file_id}`) stays readable during that window with `expires_at` in the past. A Messages request referencing such a file fails before inference. Being listed therefore doesn't prove a file is usable. Have the job compare each file's `expires_at` to the current time and skip those already past; `null` means no expiration. The field appears only without the `files-api-2025-04-14` header.